"Where do I actually click?" asks the platform lead at a car rental company. His team runs a Claude assistant that helps branch staff write damage reports, Anthropic has approved the company's application, and he can't find the screen that continues the process.

On Claude Platform, setup for Enterprise Frontier Safeguards (EFS, in beta) continues in the Verification Portal, Anthropic's site for applying to programs:

1. Go to portal.anthropic.com.
2. Under **Programs**, open **Enterprise Frontier Safeguards**.
3. Click whichever setup button appears, such as **Finish setup**.
4. Follow the prompts.

He should not click through quickly as a trial run. Some setup choices can't be undone by the company itself, and linking an organization and selecting **Customer use** are two of them. At the terms, he should stop and continue according to whether the company has decided to accept them.